Liam's landscaping-quote connector only works for people who already have an account on his company's top plan. While submitting it to the Claude Connectors Directory, he isn't sure where to say so, or how Anthropic will know whom to update about the review.

Two steps of the developer portal at claude.ai/directory/manage cover this. The Use cases step asks for the primary use cases, for what users need before they can connect, such as accounts, plans, or other setup, and for whether the connector reads data, writes data, or both. Liam states the account and plan there, and reports both reading and writing because the connector looks up quotes and creates them.

The Company step follows. It takes the company name, the website, and a primary contact for review updates.